**Review comments on a proposed Claude Code automation plan**

The plan under review reads:

```
1. Long refactor, little steering, author offline: use Channels
2. Discord message should reach Claude: use Claude Code on the web
3. Issue triage in CI on our GitLab repo: use GitHub Actions
```

**Line 1: change to Claude Code on the web.** Channels is a feature for reacting to external events, and Claude runs on your own machine in the CLI when you use it. The refactor has no triggering event, and it has to proceed while the author is offline. The web surface is the one intended for long-running tasks that need little steering. It runs in the cloud, Anthropic-managed by default, and it keeps going after you disconnect.

**Line 2: change to Channels.** A channel pushes events from a chat app like Telegram or Discord into a CLI session. Your own server can be the sender as well, and CI failures are another kind of event that channels are suited to. Add a setup step to the plan: either install a channel plugin or build your own.

**Line 3: change to GitLab CI/CD.** The idea of running Claude in the CI pipeline is correct, but the integration is the wrong one for this host. GitHub Actions covers automated PR reviews, issue triage, and scheduled maintenance, and GitLab CI/CD is its equivalent for CI-driven automation on GitLab.

The corrected plan:

```
1. Long refactor, author offline: Claude Code on the web
2. Discord message reaches Claude: Channels (CLI on your machine)
3. Issue triage in CI on GitLab: GitLab CI/CD
```